**Q: I installed the `cma-sandboxes` chart with Helm, so `helm uninstall` should clean everything up, right?**

No, and running it alone is unsafe. In self-hosted Claude Managed Agents sandboxes on Kubernetes, the dispatcher makes sandboxes for sessions, and those sandboxes and their volumes are not part of the Helm release. The chart's network policies are part of it, and they are what confine a running sandbox.

`helm uninstall` on its own therefore takes the policies away and leaves the sandboxes running, free to reach the metadata server, the cluster's API endpoint and the private ranges. The policies have to go after the last sandbox. Scale the dispatcher to zero, delete the warm pool and the sandbox claims (and on `gke` the sandboxes), wait until `kubectl -n cma get sandboxes,pods,pvc` finds nothing, and only then uninstall.